**How to prepare a Claude API prototype after trying Claude Opus 5.5 in the app**

Suppose you tested a drafting idea with Claude Opus 5.5 on claude.ai and now want to build it on the Claude API with the model ID `claude-opus-5-5`. Two published references help before you write the request code.

1. **Read the system prompt from your trial.** Anthropic publishes the system prompt for Claude Opus 5.5. It is the prompt that the model uses on claude.ai and in the Claude apps, which are the surfaces where you ran your test.

2. **Look for it in the release notes.** The text is filed in the release notes area of the Claude Platform docs, and the address ends with the model name: https://platform.claude.com/docs/en/release-notes/system-prompts/claude-opus-5-5.

3. **Label it accurately in your notes.** Record it as "the Claude Opus 5.5 system prompt for claude.ai and the Claude apps", because that is its stated scope.

4. **Start the budget from the base rates.** Claude Opus 5.5 costs $4 per million input tokens (MTok) and $20 per MTok of output.

5. **Open the full price list for the other rates.** The Pricing page at https://platform.claude.com/docs/en/about-claude/pricing includes batch discounts and prompt caching rates. For Claude Opus 5.5, the Batch API takes 50% off input and output. A 5-minute cache write costs $5 / MTok, a 1-hour cache write costs $8 / MTok, and a cache read costs $0.20 / MTok. Cache read pricing differs by model, so check it again if you switch.

6. **Note the model's status.** Claude Opus 5.5 is a legacy model that remains available, and Claude Opus 5.6 is the current Opus model to consider migrating to.